**Thinking during summary calls and block clearing**

When the Claude API makes a summary call to compact a conversation, the call inherits whatever `thinking` the request specified and stays within `max_tokens`. This holds for both routes: the `compaction` field and the `compact_20260112` edit. A related rule explains a 400 error that can appear once thinking is off. A request that still asks for thinking block clearing in `context_management` is rejected in that state.